The canva-design-brief skill clarifies three things before a Canva design is built: the audience, the objective and the deliverables. It is one of the skills in Canva Design Skills - Automations.app, a plugin that Automations.app made and that appears in the Claude marketplace with twelve independent Canva design workflows.